A junior developer wants a second look at her uncommitted changes before asking a teammate, but she doesn't want anything rewritten without her say.

Claude Code includes a built-in skill for this, `/code-review`. A skill is a folder of instructions whose full body loads when it is invoked, here by typing the slash command:

```
/code-review
```

As Anthropic describes it in its June 18, 2026 article on steering Claude Code, `/code-review` reviews the current diff and reports its findings without editing files, so any changes remain hers to make. The skill defines the playbook, which means Claude follows the same structured approach every time it is invoked. She doesn't need to write the skill or explain her review process in each session.